**When the Claude Opus 4.8 and Claude Opus 5 steps disagree, which wins?**

*Migrating Python code to Claude Fable 5.2 from Claude Opus 4.8.*

The changes specific to Claude Opus 4.8 take precedence, so learn those first. One example is that a request with no `thinking` field runs without thinking on Claude Opus 4.8 and with adaptive thinking on Claude Fable 5.2. Then work through the Claude Opus 5 steps, substituting your own starting ID:

```python
model = "claude-opus-4-8"  # Before
model = "claude-fable-5-2"  # After
```

Those steps transfer because both Claude Opus models accept `thinking: {type: "disabled"}`, forced tool choice and `computer_20251124`, return text between tool calls as `text` blocks, are available under legacy zero data retention, and share the same pricing. Models earlier than Claude Opus 4.8 have extra steps.